**Reporting progress from a long-running async tool call on Claude Platform**

An async tool call in the Claude API is one whose work keeps going after the application has given Claude a first result with the status `running`. Results sent after that first one are late results. A late result does not have to be final: when it is itself a running result, it serves as a progress update.

Consider a test job that has finished about half of its tests. The application can tell Claude so with this block:

```json
{
  "type": "tool_result",
  "tool_use_id": "toolu_01",
  "content": "Job 12: 120 of 228 tests done so far. FAILED test_login",
  "status": "running"
}
```

The `content` has to make clear that the work has not ended, which "so far" does here. It repeats the job ID, and everything else in it is output that Claude has not yet been sent.

Updates have a price. Every one of them takes a request from the application and a response from Claude. An application that forwards each log line separately pays that cost for each line, so the better practice is to buffer whatever arrives between requests and deliver it in a single block.

Sometimes the last piece of output goes out in a running result, and the job then ends with nothing new to say. The call should still get a final result, with brief `content` such as `Job 12 has finished.` The API does allow a `completed` result that has no `content` at all. The risk is that Claude might respond by calling `wait`, the tool it uses to pause for results, expecting more output.